Ben Chan, Quantium's Chief Operating Officer, said in Anthropic's case study that Claude had fundamentally changed the company's approach to coaching and development. Chan described the effect this way: "Teams are getting more frequent, consistent feedback, and our leaders can focus on deeper strategic conversations instead of basic review cycles." Quantium is a data analytics and AI consulting company that uses Claude across its business.